If your organization has a policy that requires Anthropic Human Review, that policy can refuse a Claude Admin API request attaching your own Amazon S3 bucket, and the response carries `workspace_policy_violation`; the review requirement is one example of such a refusal. When the obstacle is instead that Anthropic hasn't approved your organization to switch that review off, attach and Create Workspace requests alike return `approval_required`. Both relate to customer-owned storage in Enterprise Frontier Safeguards, a beta that needs Anthropic Human Review off.